**Questions and answers: reading a remote session transcript from the Compliance API**

*What kind of session does the transcript come from?*
It comes from a remote session. In Anthropic's Compliance API, that name covers Cowork sessions whose place of execution is a cloud environment managed by Anthropic.

*Which request retrieves it?*
A GET request to the messages endpoint retrieves the transcript of one remote session, identified in the path:

```
GET /v1/compliance/apps/sessions/remote/{claude_remote_session_id}/messages
```

*What does the transcript contain?*
It holds the prompts that the user wrote, the responses that the assistant gave, and the tool calls along with their results.

*What is left out?*
Thinking blocks are not included, and neither are images.

*Why would a `text` block be empty?*
Claude's apps can add notes for the assistant to a user's message without showing them to the user. The endpoint withholds some of these notes. When it does, the `text` block is still returned, but it is empty and carries `added_as_context: true`. An empty block with that marker shows where an app-added note was withheld.

*Is everything that the apps add withheld?*
No. The withholding applies to some notes for the assistant that the user was not shown. Other added text appears in the transcript in full.